SendMessage in Claude Code can deliver a message to a background agent that is still running. Claude Code 2.1.317, released on November 3, 2026, changed it so that such a message arrives earlier. To make that happen, the command the agent is running moves to the background, and it is not stopped.